Checking a plugin marketplace and its changed plugins in CI takes two steps in anthropics/claude-plugins-community: testing invariants I1–I11 and running `claude plugin validate`. No secret is involved, and `contents: read` is the single permission required. The composite action that performs both steps is `validate-plugins`, whose role among the three actions under `.github/actions` is the gate. This GitHub repository is deprecated and, per its README, will be archived and then deleted.